**Escalating Claude Tag silence by scope**

Suppose the Claude app is installed in Slack, Claude has joined the channel, you've checked whether Claude Tag is on, and mentions still draw no reaction and no reply. Look at how widespread the problem is. When an entire workspace or an entire Enterprise Grid is affected, the fix usually needs a Slack admin, so report it to whoever administers Slack for you. A single quiet channel is a matter for the Claude admin, the manager of your organization's claude.ai account.